**Q: My understanding is that oncall-kit sits alongside our existing incident process instead of replacing it. Is that right?**

Yes, that is how the example policy in anthropics/oncall-kit, examples/run1-webshop/ONCALL.md, describes it. Three things stay with the company's incident process, as set out in its incident-response handbook: incident severity levels, incident command and stakeholder communications. The kit plugs into that process. The policy for the fictional shop puts the limit plainly: "Claude never runs an incident and never communicates to stakeholders beyond this channel." The channel in question is the on-call channel, `#checkout-oncall`.